**Q: I heard Medgate put Claude Code in front of its whole engineering department from day one. Is that how it went?**

No, it began as a limited trial. Medgate, the telemedicine provider serving Switzerland and Germany, first deployed Claude Code in a three-month pilot with four teams and approximately 15 engineers. It ran the pilot with OWT, a consulting firm that is a Swisscom company and has more than 200 experts across Switzerland. Anthropic's case study calls OWT "Switzerland's leading technology consultancy." The decision to roll Claude Code out across the organization came afterward, following the pilot's success.